Claude Opus 4.6, Opus 4.5, Opus 3, Sonnet 4.6, Sonnet 4.5, and Haiku 4.5 support text watermarking with one condition. Their outputs may not reliably carry the text watermark, the imperceptible mark embedded in generated text, when `temperature`, `top_p`, or `top_k` is set to a non-default value. Text that these six models produced under such settings may therefore show no detectable Claude mark.